To obtain a contract assignment tier list at initialization, an attorney must supply both the purchase agreement and a contract list. The agreement alone delivers the complete workplan, its key dates and Required Consents with their deadlines. Offering only a to-do list or deal summary leaves Required Consents as placeholders within a standard skeleton, and offering nothing leaves both consents and contract lists for the attorney to enter into a standard scaffold. These four outcomes describe the `--init` mode of integration-management, the post-closing M&A tracker in the corporate-legal plugin of Anthropic's claude-for-legal repository.